The `message` field of the error body is what distinguishes the two local session 404s in the Claude Compliance API, because both have type `not_found_error`. Local sessions are those run on users' machines. For `Local session not found.`, check `GET /v1/compliance/apps/sessions/local`; if the ID is absent, its transcript is not retrievable and the ID should leave your queue. For `Local sessions are not available.` returned by every call, the list included, do the opposite: keep the queued IDs and retry on the next scheduled run.